**What `disableRemotePreviewScripts` changes for users**

`disableRemotePreviewScripts` turns off scripts in SSH and WSL HTML previews in Claude Desktop's Code tab, and users should restart Desktop after it is set so that it applies. From then on, charts and tables drawn by scripts stay empty in Browser pane previews, and the file pane shows HTML files as code with the message `HTML preview isn’t available here, so this file is shown as code.` Should Desktop pick up the setting before the restart, Browser pane previews running scripts close with a message beginning `This preview closed because scripts are turned off for previews.`